# Decision path: getting `ca.crt` and `ca.key` for an MCP tunnel

"Your own CA" is the Claude Enterprise MCP tunnel option for a Kubernetes deployment that can't have a setup token or access to `api.anthropic.com`. You provide a certificate authority (CA) as two files, `ca.crt` and `ca.key`, for the stack's setup component. Answer these questions in order.

**1. Does the tunnel already have a setup token?** If so, stop here, revoke it, and check the tunnel's CAs. The same rule applies before "Your own server certificate".

**2. Did you create a CA for this option earlier?** If not, go to question 4.

**3. Is that CA active on the tunnel, and has setup never refused it?** When both hold, as with several clusters sharing one CA, use its existing files. You neither create a CA nor add one to the tunnel. Otherwise, continue.

**4. Are you in a new, empty directory?** Create one if not, and generate a CA for this tunnel only with OpenSSL 3, in bash or zsh:

```bash
(umask 077; openssl req -x509 -newkey ec -pkeyopt ec_paramgen_curve:secp384r1 \
  -pkeyopt ec_param_enc:named_curve -nodes -sha384 -days 1825 -keyout ca.key -out ca.crt \
  -config <(printf '%s\n' '[req]' prompt=no distinguished_name=dn x509_extensions=ca \
    '[dn]' 'CN=MCP Tunnel CA' '[ca]' basicConstraints=critical,CA:TRUE,pathlen:0 \
    keyUsage=critical,keyCertSign,cRLSign subjectKeyIdentifier=hash))
```

Your company CA is not a substitute, since anyone who can read the namespace's Secrets can read the deployed key.

**5. Has the new CA been added to the tunnel?** Do that next, together with an Owner (or Primary Owner), before you give the CA to the setup component.